Reverting an automatic raise on a per-user spend limit can end in two ways in the Claude API's beta Spend Limits API. The member may get back the per-user amount held before the raise, the case named `BetaSpendLimitAutoRaiseRevertsToAmount`. Alternatively, the limit is taken away and an inherited one governs the member again, the case named `BetaSpendLimitAutoRaiseRevertsToInherited`. The type that is one or the other of these is `BetaSpendLimitAutoRaiseRevertsTo`.